After an update, Claude Desktop on a newsroom's machines stopped loading its managed settings. The desktop technician had long used a shortcut: a username and password written straight into a settings address, in the form `https://user:password@host…`.

That shortcut is the cause. Claude Desktop v1.32352.0 (2026-08-17) made a breaking change: managed-config URL settings began rejecting values that embed credentials. Configurations that relied on this fail to load until the credentials are removed.

The technician strips the username and password from every such URL and sends authentication in headers instead, with `bootstrapHeaders` (an object of bootstrap request headers) or `bootstrapHeadersHelper` (a string for a helper script). Both keys are available from v1.32885.1 (2026-08-18), a later release than the one that introduced the rejection, so the machines must reach v1.32885.1 first. Their JSON form is:

```json
{
  "bootstrap": {
    "headers": "<object>",
    "headersHelper": "<string>"
  }
}
```